**Which attempt's transcript ends up in the results?**

*Our Claude eval runner can re-run failed cases. Reviewing the code, I noticed nobody ever decided what gets saved when a case runs twice. What's the convention?*

Make it an explicit rule: decide which attempt's grade, transcript and usage land in the results. For scoring, the default is strict per attempt. A case that failed first and passed only on retry counts as a fail, unless whoever owns the eval deliberately decides otherwise.

Two related constraints hold whichever rule you pick. The grade, transcript and usage stored for a case must come from the same model call, and every attempt counts toward cost, including the ones whose grade isn't kept.